Overnight, a game studio's job for consolidating its playtest agent's notes stopped partway. Kenji arrives in the morning wanting two answers: what went wrong, and whether the work done so far is gone.

The job is a dream in the Claude API's Dreams API, a beta that requires `dreaming-2026-04-21` in the `anthropic-beta` header. A dream whose `status` is `failed` stopped with an error, and its `error` field describes that error. `error.type` holds a code such as `timeout` or `internal_error`, and `error.message` gives a human-readable explanation. As for the partial work, Kenji should look at `outputs`. If it references a memory store, that store keeps whatever the dream wrote before stopping. The array can also be empty, when the dream failed before recording an output store. The status `failed` is final, so this dream will not change status again.